Get Activity Summaries (`GET /v1/organizations/analytics/summaries`), the Claude API's daily activity report for Claude Enterprise organizations, does not serve real-time numbers. Data typically becomes available with a 1-day lag, and the exact lag varies by query. Figures already returned may be revised by a few percent over the following days. If a request with a `read:analytics` key asks for a date that is too recent, the error names the latest available day.